**What's a "self-hosted Agent Proxy"? Is it just the Agent Proxy that Claude Tag already uses?**

They are separate. Anthropic runs Agent Proxy for Anthropic-hosted environments. A self-hosted Agent Proxy is one that you run in your own network to carry the outbound traffic of sessions in a self-hosted environment, where sessions run on runners inside your network. For the requests it checks, it asks Anthropic how to handle them, adds credentials for the request's host, and forwards the request from your network. The self-hosted Agent Proxy is in public beta and has documented limits, which you should check before you set one up.